**Reference: The Tools of Coefficient SuperAgent**

Coefficient SuperAgent, a plugin in the Claude marketplace that answers questions about company data, exposes twenty tools. Every name begins with the prefix `coeff_`. They are grouped below by subject.

Data sources and queries:

```
coeff_connect_data_source
coeff_describe_data_source
coeff_list_data_sources
coeff_query
coeff_fetch
```

Display:

```
coeff_show_chart
coeff_show_data_table
coeff_list_dashboards
coeff_open_dashboard
```

The display group matches how SuperAgent presents results. Charts, dashboards and data tables appear directly in Claude, and a dashboard opened there keeps working filters.

Playbooks and tasks:

```
coeff_list_playbooks
coeff_get_playbook
coeff_run_playbook
coeff_list_tasks
coeff_get_task
coeff_run_task
```

These six names follow one pattern: list, get and run, once for Playbooks and once for tasks. Playbooks are what a team runs through SuperAgent for work it repeats.

Remaining tools:

```
coeff_find_send_targets
coeff_send
coeff_list_conversations
coeff_poll
coeff_respond
```

Among SuperAgent's features is sharing an answer or a chart in Slack or by email. Before anything is shared, Claude asks the user to confirm.

The counts are five data source and query tools, four display tools, six Playbook and task tools, and five others, for a total of twenty. A reader who meets a tool name starting with `coeff_` in this list can place it as belonging to Coefficient SuperAgent.